Small business owners who want tactical guidance on judging AI outputs with discernment can find it in a course built around their workflows, tools and broader needs. Anthropic developed that course together with PayPal and put it out when it launched the Claude for Small Business plugin. Its name, as given in Lina Ochman's article of September 10, 2026, is AI Fluency for Small Businesses.